**Why generation ended in MCP sampling**

Generation can end for several reasons when a Model Context Protocol (MCP) server requests a completion via the client. Reaching the token limit is reported as `"maxTokens"`. A model's wish to call tools appears as `"toolUse"`. Hitting one of the requested `stopSequences` yields `"stopSequence"`, and handing the conversation to the other party yields `"endTurn"`. All four are values of the sampling result's `stopReason` field, but a server can also see others, since implementations MAY supply arbitrary ones. Protocol version `2026-07-28` deprecates sampling.